**The `read:claude_tag` scope**

`read:claude_tag` is the only scope needed to audit settings with the Claude Tag API, which is in beta for Claude Enterprise organizations. The credential is an Enterprise Admin API key. With that key in the `ANTHROPIC_API_KEY` environment variable, a Python SDK client is created with no arguments and can read a channel:

```python
import anthropic

client = anthropic.Anthropic()

channel = client.beta.organization.claude_tag.slack_channels.retrieve(
    "slch_011CZkZmRt4vNq8sHbYw2KdX",
    include_inherited=True,
)
```